A reliable customer who is late once and a customer who is late repeatedly call for different tones. Claude can write payment reminders that reflect this, friendlier for the first and firmer for the second, by scoring each customer's past payments and ranking the overdue invoices. The drafts then go to the owner for reading, editing and approval, and the owner names the ones to send. These history-matched reminders are part of /plan-payroll, a skill in the Claude for Small Business plugin.